**Q: I'm new to this, so bear with me. If I let Claude use a saved login in a browser task, I assume Claude reads my password and types it in itself. Is that how it works?**

No. With saved logins for Claude's browser tasks, the beta feature Anthropic announced on Dec 18, 2026, the browser is what enters your password, and password fields are hidden from Claude. A separate question is who can unlock the stored password. By default it is locked with your passkey and you approve each sign-in. If you set a login to "Always allow", Anthropic holds the encryption key for that login and can open the password.